An observatory's night-log summarizer runs as a Kubernetes pod, and a companion job runs on a bare-metal machine beside the telescope. The runbook author needs to state where to stand when fetching each one's identity token to test Claude API access.

The token is a JWT-SVID, which Workload Identity Federation exchanges for an Anthropic access token. SPIRE's Workload API attests the calling process, so the location depends on the registration entry.

- **Kubernetes entry:** run the command inside a pod that satisfies the entry's selectors and has the agent socket mounted. `kubectl exec` is one way in.
- **VM or bare metal:** run it as the user or process that matches the entry's `unix:` selectors.

The command is the same in both places:

```bash
spire-agent api fetch jwt \
  -audience https://api.anthropic.com \
  -socketPath /run/spire/sockets/agent.sock \
  -output json
```

From an unattested host shell, it returns `no identity issued`.